Sam, a junior developer covering on-call, clicked the button to run a failed release again and it went through. He would like to close the ticket as fixed and go to bed.

Anthropic's On-Call Kit advises against that in its example deploy-rollout triage reference. When "retry the deploy" fixed it and nothing else changed, it usually means there is a race or a dependency blip rather than a fix, and the problem will be back. The kit's fictional history shows the pattern three times: INC-135, INC-140 and INC-153.

Sam should log the incident as unresolved in `lessons.md`, the file whose entries later graduate into triage references, and note that a retry was what got the deploy through. In the reference's words, "a retry that works is evidence, not resolution."